Running critical infrastructure and defending it usually doesn't call for the tier of Claude access that Anthropic reviews in depth with the US government. That tier targets organizations whose focus is red teaming systemically important infrastructure. An applicant has two things to establish: authorization to test such systems, and a detailed account of what Red Team Access doesn't let it accomplish. The tier is Specialized Access in the Cyber Verification Program (CVP), and only organizations can apply.